The SDK tool runner (beta) calls the Claude API, executes your tool functions and feeds the results back until Claude stops calling tools. It already covers two control needs: error interception, where you inspect a tool result before Claude gets it, and result modification, such as adding `cache_control`. Neither is a reason to leave the runner. Three other needs point the opposite way: human-in-the-loop approval, custom logging and conditional execution are best handled in a manual agentic loop that you write yourself.